The price "4.50" appears three times in a café chain's menu-board file: for a latte, a muffin and a juice. A manager wants only the muffin changed, but the developer's Python code edits whichever occurrence comes first.

Edits come from `claude-haiku-5-5` through Claude Platform's text editor tool (`str_replace_based_edit_tool`, type `text_editor_20250728` for Claude 4 and later models). Its `str_replace` command swaps `old_str` for `new_str`, and the replacement should match exactly one location to avoid unintended edits. When it matches several, the application leaves the file alone and answers the call with an error `tool_result`:

```json
{
  "role": "user",
  "content": [
    {
      "type": "tool_result",
      "tool_use_id": "toolu_01A09q90qw90lq917835lq9",
      "content": "Error: Found 3 matches for replacement text. Please provide more context to make a unique match.",
      "is_error": true
    }
  ]
}
```

The message states how many places matched and asks for more surrounding text, such as the line with the muffin's name.